# Exercises: gated browser members in TypeScript

These exercises use the beta browser toolset in the Claude TypeScript SDK. `MyBrowser` is a driver class that implements `javascript_exec` and `file_upload`, and `makeConfirm()` is a factory that returns an approval callable with its own `granted` set.

```typescript
const browser = new MyBrowser(backend, {
  configs: { javascript_exec: { enabled: true }, file_upload: { enabled: true } },
  confirm: makeConfirm(),
  urlPolicy
});
```

**1. What must be added before both members are ready to use?**
`file_upload` requires a `filePolicy`. `javascript_exec` should remain off unless egress rules restrict the browser's outbound connections to the task's hosts.

**2. The callable ends with the lines below. A person approves a script, and Claude later submits it with one character changed on the same page. Is the person asked?**

```typescript
if (scheme !== "http:" && scheme !== "https:") {
  return askUser(question);
}
const key = `${name} ${page} ${detail}`;
if (!granted.has(key) && (await askUser(question))) {
  granted.add(key);
}
return granted.has(key);
```

Yes. The key joins the member name, the page URL and the escaped input (`detail`), so a changed input is a new key.

**3. The same call arrives three times in a tab with no URL. How many prompts appear?**
Three. Without an `http` or `https` URL there is no web origin, and nothing is remembered.

**4. `detail` comes from a helper that runs `JSON.stringify(value, null, 2)` and replaces matches of `/[^\n\x20-\x7e]/g`. What happens to `ñ`, and to the line breaks?**
The replacement is `\u` followed by `match.charCodeAt(0).toString(16).padStart(4, "0")`, which gives `\u00f1`. Newlines and printable ASCII are left alone.

**5. A server handles 20 users. How many times should it call `makeConfirm()`?**
Once per toolset, and each user gets a separate toolset, so at least 20 times. Each call starts with an empty `granted` set.